Harvey's contract review feature runs any agreement against a firm's playbook and returns a redline in minutes, according to the Claude Marketplace listing for the Claude-powered legal platform. The listing frames the benefit in negotiation terms: "You see what to push on before you get to the table." These are the provider's statements about the feature.